One misplaced metric declaration affects several outputs of a Claude app eval at once. If a constant format check ends up as the lead number, it is what the Summary tab shows, what the lite report follows, what the trajectory file tracks and what `--verify` looks at. In the `/claude-api build-eval` workflow these four share a single reference point, the headline metric, chosen from `metrics` in `_state.json` (first binary entry, otherwise the first entry).